**MCP tool search on Agent Platform, by model generation**

MCP tool search is the alternative to loading Model Context Protocol (MCP) tool definitions upfront, and Claude Code chooses between the two by model generation on Google Cloud's Agent Platform (formerly Vertex AI). Tool search is enabled by default for Claude Opus 4.5, Sonnet 4.5, Haiku 4.5, and later models. Earlier models get their MCP tool definitions loaded upfront, because their Agent Platform serving stacks reject the required beta header. Setting `ENABLE_TOOL_SEARCH=true` doesn't override that.